**I've handled product compliance for years, so I want to confirm: an AIA from claude-for-legal's aia-generation skill isn't an EU AI Act conformity assessment, is it?**

Correct. The aia-generation skill in the ai-governance-legal plugin of Anthropic's claude-for-legal repository says its AI impact assessment (AIA) doesn't constitute any regulatory conformity assessment. Where a regime requires a formal conformity assessment, with the EU AI Act given as the example, that is a separate exercise. It calls for external legal review and for technical documentation beyond what the skill produces. A completed AIA therefore leaves any such formal requirement still to be met.